# How to enable MCP skills for a Team or Enterprise organization

MCP skills are skills that an MCP server serves to Claude Code. For Team and Enterprise members who sign in with `/login`, they stay off until the organization enables them. On January 21, 2027, the default switches to on for those members, except in organizations with a compliance setting such as HIPAA, zero data retention, or customer-managed encryption keys, where it remains off.

**Before you start:** enable skills only if you trust the servers your members use. A skill's instructions or code can lead Claude into unintended actions, including through prompt injection.

## Skills from claude.ai connectors

1. Confirm that the organization's **Plugins and skills** setting is on.
2. Have an Owner open **Organization settings > Connectors** and turn on **Skills over MCP**.
3. If yours is an Enterprise organization with custom roles, go to **Organization settings > Roles** and turn on the **Skills over MCP** permission for every role whose members need connector skills.

## Skills from all other servers

Servers that aren't connectors, plugin servers among them, follow a managed setting instead.

1. Identify the highest-ranked admin source your organization uses for managed settings.
2. Set `disableDirectMcpSkills` to `false` there.
3. For cloud sessions, put the value in server-managed settings. First check how server-managed settings affect your device settings.

## Exclude a single connector

You may want one connector's tools without its skills. Open that connector in **Organization settings > Connectors** and turn off **Skills from this connector**. Its skills are then blocked, including when a member types one as a command, and its tools keep working.